Before adding an API key for the company's monitoring service, a systems administrator named Oluwaseun wants to understand one thing. Claude makes many outbound requests while working in Slack, so what decides which of them carry this key?

In Claude Tag, the second generation of the Claude app in Slack, the answer is a rule. Agent Proxy, the network layer that injects credentials into Claude's outbound requests, checks every outbound request against match conditions, and those conditions are the rule. Each credential has a rule that decides which requests it can be attached to. Agent Proxy adds the credential at the network boundary, outside the sandbox, when a request matches the rules an admin set. Oluwaseun's monitoring key therefore goes only onto requests that match its rule. Anthropic runs Agent Proxy for Anthropic-hosted environments.